Someone who keeps markdown notes and wants help finding, rewriting or restructuring them can run Claude Code in that folder, since the tool handles any directory and treats such content the way it treats code. A notes vault or a docs folder both qualify. Editing a note in another app at the same time is compatible with this: Claude picks up the edit on its next read of that file, because files are read anew with every tool call.